While reviewing example code, a developer on a customer support team tries the forgotten-password path with an address that was never registered. The result says it succeeded, and she suspects a bug.

The behavior is deliberate. In Anthropic's guide "Scaling agentic coding across your organization", the sample `AuthSystem` shown as Claude Code's response handles an unknown email inside `request_password_reset` like this:

```python
user = self.db.get_user_by_email(email)
if not user:
    # Don't reveal if email exists or not
    return {'success': True, 'message': 'Reset instructions sent if email exists'}
```

The code comment states the reason, which is to avoid revealing whether the email exists. For an unknown address the method returns at that point with the message "Reset instructions sent if email exists". For a known address it generates a reset token, calls `_send_reset_email`, and returns success with the message "Reset instructions sent".